# Design note: a per-turn log record for a TypeScript Agent SDK service

**Goal.** Write one log row for each `SDKResultMessage` (`type: "result"`), the final result message of the TypeScript Agent SDK.

**Outcome column.** Store `subtype` unchanged. It is `"success"` on the success arm of the union, and on the error arm it is `"error_max_turns"`, `"error_during_execution"`, `"error_max_budget_usd"` or `"error_max_structured_output_retries"`.

**HTTP status column.** Fill it from `api_error_status`, which only the success arm defines. The value is the status code of the API error that terminated the conversation. A turn that ended with no API error leaves the field `null` or omits it, and we store both cases as `null`.

**Message link columns.** `user_message_uuid` identifies the sent message that the turn answered, and `user_message_uuids` holds the `uuid` of each sent message that Claude Code answered in that turn. Either arm may carry them and both are optional, so the columns are nullable.

**Command column.** From Agent SDK v0.3.268, a success result has `local_command` when a command such as `/compact` completed the turn without entering the agent loop. It is absent when the loop ran or no command ran. Reports must group by the folded name, which has only lowercase letters and underscores: `/reload-plugins` becomes `reload_plugins`. MCP server commands and the built-in `/mcp` share the value `mcp`, and commands we define ourselves share `custom`. The column can't distinguish our own commands from one another, and it never holds arguments.

```typescript
if (message.type === "result") {
  const onSuccessArm = message.subtype === "success";
  const row = {
    subtype: message.subtype,
    isError: message.is_error,
    httpStatus: onSuccessArm ? message.api_error_status ?? null : null,
    command: onSuccessArm ? message.local_command ?? null : null,
    answered: message.user_message_uuid ?? null,
    answeredAll: message.user_message_uuids ?? null,
  };
  console.log(row);
}
```